**Organization settings > Connectors** in claude.ai is where an Owner removes the old connectors after a Claude Enterprise MCP tunnel marked "This is a beta tunnel" has been replaced. The Owner removes each custom connector that points at the old domain, but only once members have connected to the new ones. New connectors are needed because the replacement tunnel has a new domain, which changes every connector's URL. An Owner adds any that weren't added during setup, and members connect again.